**I'm picturing a long back-and-forth where Claude asks one hiring question, I answer, it asks the next, and so on. That's how the job-post-builder intake goes, right?**

No. The role intake reference for the job-post-builder skill in Anthropic's Small Business plugin tells Claude to ask for whatever is genuinely missing in one grouped message rather than one question at a time. It also covers the case where you have already supplied most of the details. Claude is then meant to extract them and confirm them with you rather than ask again. That includes a preference you stated along the way, such as "send it to DocuSign", which Claude should pick up from your own words and confirm.